**What did the plain retriever score in Anthropic's RAG cookbook, and should my run match it?**

**Answer:** In the recorded run of the Claude Cookbook's "Retrieval augmented generation" guide (July 2, 2024), the Basic RAG retriever was tested on 100 questions. It reached an average precision of 0.4283, an average recall of 0.6592 and an average mean reciprocal rank (MRR) of 0.7367.

Precision is the share of retrieved chunks that were correct, and recall is the share of correct chunks that were retrieved. MRR averages 1 divided by the rank of the first correct chunk.

An exact match isn't expected. The guide's recorded numbers came from a run with Claude 3 Haiku generating answers and Claude 3.5 Sonnet judging them, so a re-run on current models may produce different absolute values.